**Three mistaken conclusions about a working MCP tunnel connector in Claude Enterprise**

An MCP tunnel lets Claude call an MCP server on a tunnel hostname, an address that accepts connections only from Claude. Members use the server through a connector in claude.ai. When that connector first shows as connected after OAuth sign-in, it is tempting to conclude more than the result supports.

**"It's connected, so the tools are verified."**
Connecting the connector checks OAuth sign-in. The MCP server's tools have a check of their own, which is to test the tunnel with a tool call. A team that wants evidence for both sign-in and tools runs both checks.

**"It works today, so nothing about it is time-bound or capped."**
MCP tunnels in Claude Enterprise have limits, and these include credential lifetimes and maximums. A sign-in test reports on one attempt, so an operator who is planning for ongoing use reads the limits and credentials reference for how long credentials last and what the maximums are. One OAuth detail also bears on staying connected: with **Tunnel OAuth configuration**, the connector setting that holds the authorization server's URLs, **Requested scopes** should include `offline_access` if the authorization server's metadata lists it, so that members stay connected.

**"Traffic goes through the tunnel, so security is fully covered."**
The security model for these tunnels draws a line between what a tunnel protects and what remains. A description of the deployment that lists only the first part is incomplete. Whoever writes up the setup should record both sides of that line.